A team swaps in a smaller Claude model expecting quicker tasks, times the result and finds the task completing later than before. Another team adds a prefetch and sees the first token arrive late. Either outcome is possible on the Claude API, and neither could have been read off an estimate of calls, tokens and output speed. Only measurement exposes them, because the task-time equation that combines those quantities is a first-order approximation.